**Removing agent-loop boilerplate from Claude API code**

Hand-written tool use with the Claude API repeats the same plumbing: a `while (true)` loop around `client.messages.create`, a check of `stop_reason` for `"tool_use"`, and lines that append results to the conversation, such as this TypeScript:

```typescript
messages.push({ role: "assistant", content: response.content });
messages.push({ role: "user", content: toolResults });
```

None of those pieces has to be written by hand. The looping, the stop reason handling and the return of tool results can all be handed to the SDK's tool runner, called in TypeScript as `client.beta.messages.toolRunner`. It ships in beta for TypeScript, Python, Ruby, C#, Go, Java and PHP.